Agent Mode inside Microsoft Excel is powered natively by Claude, according to Anthropic's article "Advancing Claude for Excel and PowerPoint." This means that Microsoft 365 Copilot customers can build, edit, and analyze workbooks side by side with Copilot. Anthropic mentioned it alongside the ways organizations can access its own Claude for Excel and Claude for PowerPoint add-ins.